**Porting a demo from `claude-sonnet-5` to `claude-sonnet-5-6` in Python. It pins `get_weather`. Which lines change?**

On Claude Sonnet 5, the pin is `tool_choice={"type": "tool", "name": "get_weather"}`. Claude Sonnet 5.6 rejects that, so change the model ID, make the tools strict, switch to `auto`, and name the tool in the user message:

```python
client.messages.create(
    model="claude-sonnet-5-6",
    max_tokens=1024,
    tools=[{**tool, "strict": True} for tool in tools],
    tool_choice={"type": "auto"},
    messages=[
        {
            "role": "user",
            "content": "What's the weather in Paris? Use the get_weather tool.",
        }
    ],
)
```

Treat this Python SDK call as a minimal illustration. A real request should set an effort level and leave room for thinking, or the response can stop before the tool call. It should also mark only the tools that need it as strict. With `auto`, the model can answer without the tool, so handle that case.